# How to stream extended thinking from Claude Sonnet 5.5 in Python

With extended thinking, Claude works through a complex task in `thinking` content blocks and then uses what it found to write the final answer, which gives you a view of its step-by-step reasoning. Streaming with the Anthropic Python SDK lets you print that content as it arrives.

**1. Open the stream.** Use `client.messages.stream(...)` in a `with` statement. The `thinking` and `output_config` arguments are the same ones that a non-streaming `client.messages.create` call takes. The type `"adaptive"` lets Claude Sonnet 5.5 decide how much to think, and `effort` steers how hard it thinks.

**2. Request readable thinking.** Include `"display": "summarized"`, because the Claude Sonnet 5.5 default of `"omitted"` returns empty thinking text.

**3. Size `max_tokens` for both parts.** Tokens spent on thinking count toward that limit, so allow extra room. The Claude Cookbook examples for this model set it to 16000.

**4. Branch on the event type.** A `content_block_start` event names the block type. A `content_block_delta` event carries either a `thinking_delta` or a `text_delta`.

```python
import anthropic

client = anthropic.Anthropic()

with client.messages.stream(
    model="claude-sonnet-5-5",
    max_tokens=16000,
    thinking={"type": "adaptive", "display": "summarized"},
    output_config={"effort": "xhigh"},
    messages=messages,
) as stream:
    for event in stream:
        if event.type == "content_block_start":
            print(f"\n--- {event.content_block.type} ---")
        elif event.type == "content_block_delta":
            if event.delta.type == "thinking_delta":
                print(event.delta.thinking, end="", flush=True)
            elif event.delta.type == "text_delta":
                print(event.delta.text, end="", flush=True)
```

Here `messages` is the usual list of `role` and `content` dictionaries.